A language-tutoring app written in Rust has two needs. Its nightly job wants each reply from Claude as one finished value, while its chat window should handle a reply as a series of events. Amara, the app's only backend engineer, uses the beta messages resource of the Anthropic Rust SDK and wonders whether she needs two endpoints.

One endpoint serves both. `client.beta().messages().create(MessageCreateParams)` and `client.beta().messages().create_stream(MessageCreateParams)` each send `POST /v1/messages` and take the same params type, `MessageCreateParams`. They differ in what comes back when awaited. `create` returns a `BetaMessage`, which suits the nightly job. `create_stream` returns an `EventStream<BetaMessageStreamEvent>`, a stream of events, which suits the chat window. Amara picks between them by method name, and both return types carry the `Beta` prefix because the calls go through `client.beta()`.